# How to prepare a Linux machine for the Zoom Video SDK

The partner-built Zoom plugin in Anthropic's knowledge-work-plugins GitHub repository includes a guide called Session Join Pattern, stored at `skills/video-sdk/linux/examples/session-join-pattern.md` inside the plugin. It is a complete, working example of joining a Zoom Video SDK session on Linux, and it covers JWT generation, session configuration, event handling and cleanup. Before any of that code runs, the guide sets up the machine in the steps below.

**1. Install the system dependencies.** Refresh the package index first, then install the build tools and the libraries that the guide lists:

```bash
sudo apt update
sudo apt install -y build-essential gcc cmake libglib2.0-dev liblzma-dev \
    libxcb-image0 libxcb-keysyms1 libxcb-xfixes0 libxcb-xkb1 libxcb-shape0 \
    libxcb-shm0 libxcb-randr0 libxcb-xtest0 libgbm1 libxtst6 libgl1 libnss3 \
    libasound2 libpulse0
```

**2. On headless Linux, add the audio setup.** The guide labels this step as being for headless Linux. It installs `pulseaudio` and writes a configuration file, `~/.config/zoomus.conf`, whose `[General]` section holds one setting:

```bash
sudo apt install -y pulseaudio
mkdir -p ~/.config
echo "[General]" > ~/.config/zoomus.conf
echo "system.audio.type=default" >> ~/.config/zoomus.conf
```

The first `echo` uses `>` and so writes the file from scratch, while the second uses `>>` and appends the setting beneath the heading.

**3. Create the log directory.** The last prerequisite is a folder under the home directory:

```bash
mkdir -p ~/.zoom/logs
```

With these steps done, the guide moves on to generating the token that a client needs in order to join a session.